To search legislation and material from official bodies, a Claude plugin for Lithuanian and EU law provides a group of tools. The names `search-laws`, `search-legal-acts` and `search-legal-sources` refer to legal texts. Three more refer to municipalities and organizations: `search-municipalities-documents`, `search-organization-documents` and `search-organization-websites`. Together with `get-legal-research-instructions`, these tools belong to the Vasara plugin in the Claude marketplace.